# Decision Guide: Where Does This Code Belong in a Zoom Meeting SDK Android App?

A developer structuring an Android app around the Zoom Meeting SDK has to decide which part of the system owns each responsibility. The Android architecture guide in the Zoom plugin, a partner-built Claude plugin in Anthropic's knowledge-work-plugins repository on GitHub, offers four places to put things: an app UI layer, a meeting orchestration layer, an SDK facade layer and a backend signing service. The guide also states three reasons for that split, and they help settle common placement questions.

**Where should the SDK secret live?** On the server. The first reason the guide gives for its layering is that it "Keeps SDK secret server-side."

**Should the UI handle authentication or security logic?** No. According to the guide, the split prevents the UI from owning auth/security logic, so that work belongs outside the app UI layer.

**What about a failed attempt to join or start a meeting?** The third stated reason covers this case: the split enables a deterministic retry policy on join/start failures. Deterministic here means that retries follow fixed, predictable rules.

**Which layer holds the `mobilertc.aar` interfaces and controllers?** The SDK facade layer, which the guide defines as consisting of exactly those interfaces and controllers. A facade is a front through which other code reaches a library.

These three reasons (a server-side secret, a UI free of auth/security logic, and deterministic retries) are the Zoom plugin guide's full stated rationale for its four-layer model.